Priya manages rental properties from an iPhone, a Mac at home, and a Windows PC at the office. Claude signs in to her maintenance vendor's site without trouble from the iPhone, yet the Windows app offers nothing similar.

The difference comes from where saved logins, the stored website credentials that Claude signs in with, are supported. The beta (a gradual rollout on Pro, Max, and Ultra plans in the US) works in Claude on the web, Claude for Mac on macOS 15 or later, Claude for iOS, and Claude Duet outside the Android and Windows apps. Claude for Android, Claude for Windows, and Claude in Chrome don't support it yet. As for browsers, Claude can use these logins in the cloud browser and in the built-in browser in Claude for Mac. At the office, Priya can switch from the Windows app to Claude on the web.